A piano teacher's practice-planning app keeps notes on each student between sessions. Its developer has begun a Python helper that guesses where the notes will appear on disk and appends those folders to the agent's permitted paths. He also wonders whether his spare Windows PC can host it.

The helper is unnecessary. In self-hosted Claude Managed Agents, a memory store is held by Anthropic, copied into your sandbox for the session, and synced back. The SDK's `EnvironmentWorker` adds the session's memory store directories to `allowed_roots` and `read_only_roots` itself. Those lists confine `read`, `write`, `edit`, `glob` and `grep`, and they place no restriction on `bash`.

The Windows PC will not do. Memory stores need a POSIX host, meaning Linux or macOS, with a writable `/mnt/memory`. Windows is excluded because the worker opens memory files with `O_NOFOLLOW`.